After watching a travel agency's itinerary agent run on Claude Fable 5.2, a developer has three complaints: it goes silent for long stretches, requests needless approvals, and writes dense final reports. She pastes in three prompt additions at once. Results shift, the token count moves, and she can't tell which addition did what.

The recommended method for Claude Fable 5.2 is to change one thing at a time. For each behavior observed, add the text or follow the advice for that behavior alone, then measure two things on the agency's own tasks: its effect and its token cost. She would roll back, add only the report-writing text, measure, and then try the next change.

Each trial belongs in a new conversation. On Claude Fable 5.2, resuming a stored conversation after changing `system` or `tools` can return a 400 error, so mid-conversation instruction changes go in the newest turn.